**Getting Remote Control back after a login failure**

Restoring a Remote Control connection that Claude Code dropped over a login problem always starts with signing in again through `/login`. Whether a second step follows depends on how the `Remote Control disconnected` message ends. An ending of `run /login to restore Remote Control` means the sign-in is enough, because Claude Code reconnects by itself afterward. For the other login messages, such as those ending `run /login, then /remote-control` or `run /login to re-authenticate`, reconnect the session yourself with `/remote-control`.